A company that wants an embedding model fine-tuned on its own data can ask Voyage AI, which is able to fine-tune embeddings for a company according to the Claude Cookbooks embeddings guide. Requests for trial access go the same way. In both cases the guide tells readers to get in touch by email, writing to contact@voyageai.com.